The OpusClip plugin for Claude, which clips long videos into short ones, includes several tools for uploads and projects. Its Claude marketplace listing shows `opusclip_create_upload_link` for uploads. For projects it shows `opusclip_submit_project`, `opusclip_list_projects` and `opusclip_share_project`. All four appear among the 24 tools on the OpusClip tool list.